**A stop button that covers only the agent's turn**

Suppose an app built on Claude Managed Agents (beta) has a stop button, and a user presses it while a workflow run is reviewing hundreds of contracts. A workflow run is the server's execution of a multi-agent program written by the session's agent. The button can cut the agent's turn short, yet the review remains open: it might be paused or still working, and the run's events might not say. This is how `user.interrupt` behaves when it omits `session_thread_id` (`SessionThreadID` in C# and Go) or names the primary thread.